Claude Science, the beta research feature in Claude, can run code on your own computer through the Claude desktop app. This works on a Mac, a Linux computer, or a Windows PC. Enterprise members need their admin to turn it on first. On a Mac or Windows PC, the code runs by default inside a virtual machine, which helps protect the computer by keeping the code separate from your other software and from any files you haven't added. Inside that virtual machine, code can read and save files in the folders you add to the chat.